**Citing whole articles instead of sentences**

Suppose a support bot on the Claude API should cite an entire help center article and not individual sentences. Put the complete article body in one text block and make that the only item in the source's `content` list, as in this Python `source` value:

```python
source = {"type": "content", "content": [{"type": "text", "text": body}]}
```

With `"citations": {"enabled": True}` on the document block, the article becomes a single citable chunk, so `cited_text` in the response contains all of it. The document type that makes this possible is the custom content document.